While linking Claude to her nonprofit's Google Cloud project, Rosa hesitates. Claude has to trade one token for another to get in, and she has just seen an option that stops Claude from creating credentials. She suspects that it will break sign-in, and that she must list Google's token servers among the permitted addresses.

Neither change is needed. For a Google Cloud connection in Claude Tag, the token exchange happens inside Agent Proxy, the component that swaps Claude's short-lived identity token for a Google credential and attaches it to requests. That includes acting as the service account, when one is named. The exchange isn't affected by the **Block requests that mint new credentials** checkbox or by the allowed hosts.

Rosa leaves the checkbox selected and fills **Allowed Google hosts** only with the hosts Claude needs for its work, such as `storage.googleapis.com`.